`bash_code_execution_tool_result` is the block in a Claude API response that carries code execution output from the code execution tool, which runs code server-side in a sandboxed container. Its `return_code` indicates whether the run succeeded or failed. A companion block type, `text_editor_code_execution_tool_result`, holds the results of file operations, meaning the creating, viewing and editing of files that Claude performs in the container.